A host listed in `allowed_hosts` normally accepts any request from a Claude Managed Agents (beta) cloud sandbox on `limited` networking. One group of hosts stays restricted even after being listed there: only some `GET` and `HEAD` requests get through to it. That group is Go's module services and sites, with `go.dev`, `goproxy.io` and `proxy.golang.org` as examples.